**Recognizing a failed Grafana datasource query**

When a Grafana datasource query fails, its `frames` array comes back empty and two fields are filled in: `results.<refId>.error` and `results.<refId>.errorSource`. Here `<refId>` is the identifier that the query carried in the request. Otherwise, `results.<refId>.frames` holds data frames, each with a `schema` object and a `data` object whose `values` is an array of arrays. This is the response format of `/api/ds/query`, according to the grafana-api skill reference in Anthropic's claude-tag-plugins repository.